`agent` is a Claude Code setting that runs the main thread as a named subagent, a built-in or custom agent with its own prompt, tools and model. With the key set, Claude Code applies that subagent's system prompt, tool restrictions and model to your session. The key has a second job: it sets the default agent for sessions you dispatch from `claude agents`.

```json
{
  "agent": "code-reviewer"
}
```